**Dynamic workflows on a self-hosted Claude Managed Agents server**

Dynamic workflows, a beta feature, let an agent handle a job that is too big for one pass. The agent writes a script, the script starts many agents, and it then combines what they return. Faced with hundreds of documents to review, for instance, an agent might write a script that launches one agent per document. On self-hosted Claude Managed Agents, your own server executes that script in the background, and each execution is called a workflow run. Organizations request access to the self-hosted product through their Anthropic account team.

A run has two kinds of participants, and their access differs.

The first is the script. It executes inside the server's own process, and no other agent-written code does that. An interpreter stands between the script and the host: it blocks files, the network, other programs, environment variables, credentials, and other sessions. The interpreter itself is not wrapped in a sandbox.

The second is the set of agents that the script starts. They are threads of the session in which the run began. An agent defined by the script works with the tools, the credentials, and the permission policies of that session's agent.

Which agents can do this depends on the multiagent type. Any agent of type `multiagent_20261001` has workflows unless its definition switches them off, and such an agent may begin a run on its own initiative, with nobody asking for one.